**Before sending it to the whole team**

Noor, a regional sales manager, has a finished set of competitor sheets from Claude and is about to share them with sixty reps. One sheet quotes a rival's price, another gives the date a feature shipped, and a third names a customer.

Those details need checking first. Claude excels at identifying patterns in deal notes and at synthesizing information across competitors, but specific competitor pricing, feature launch dates and customer names in a battlecard (a quick-reference sheet for selling against one rival) should always be double-checked before sharing. To make verification easy, Noor instructs Claude to include citations and reference links:

```
Add citations and reference links for every competitor price, feature launch date and customer name in these battlecards.
```

She then follows each link, confirms the detail herself, and only afterwards distributes the battlecards.